AWS SigV4 signing authenticates the curl example for List Session Resources on Claude Platform on AWS. This beta endpoint lists a Managed Agents session's resources. The `--aws-sigv4` option names the region and `aws-external-anthropic`, `--user` supplies the access key ID and secret access key, and `x-amz-security-token` carries the session token:

```bash
curl https://aws-external-anthropic.$AWS_REGION.api.aws/v1/sessions/$SESSION_ID/resources \
    -H 'anthropic-version: 2026-10-21' \
    -H 'anthropic-beta: managed-agents-2026-04-01' \
    --aws-sigv4 "aws:amz:$AWS_REGION:aws-external-anthropic" \
    --user "$AWS_ACCESS_KEY_ID:$AWS_SECRET_ACCESS_KEY" \
    -H "x-amz-security-token: $AWS_SESSION_TOKEN" \
    -H "anthropic-workspace-id: $ANTHROPIC_AWS_WORKSPACE_ID"
```